# `400`, `401`, `402`, and `403` on a compaction summary request

`401`, `402`, or `403` on a compaction summary request (the request that summarizes a conversation to shorten it) in Claude Desktop on third-party (3P) means that the LLM gateway credential expired or the gateway's quota for the user is spent. For expiry, have the user sign in again or issue a new key; for a spent quota, raise it. A `400` with the gateway's own error text means the gateway itself rejected the request, for example on its own request-size or token limit. Raise or remove that limit for these requests.